A release engineer, Gustavo, needs to try a Claude Code plugin temporarily in three situations: from a checkout on his laptop, from a build hosted online, and in a session launched by a wrapper whose command line he can't change.

Claude Code has three ways to load a plugin for a single session, and they match his cases. `--plugin-dir` loads from a directory or `.zip` on disk. `--plugin-url` loads a `.zip` from a URL, which should be an archive he controls or trusts. When a flag can't be added, an environment variable does the job: `CLAUDE_CODE_PLUGIN_DIRS` lists absolute plugin paths and requires Claude Code v2.1.280 or later.

```bash
claude --plugin-dir ./my-first-plugin
claude --plugin-url https://example.com/my-first-plugin.zip
```

Project and local settings can't set that variable, and managed settings can turn off both `--plugin-dir` and `CLAUDE_CODE_PLUGIN_DIRS`.